**Q: I've set up tests to gate the end of a Claude Code run, but I'd like lint and type errors caught as it goes, not only at the finish. What handles that?**

A post-tool-use hook does. In Claude Code, you can have a post-tool-use hook lint and type check after every edit. It pairs with a stop hook, which runs your tests and refuses to end the turn on a failure.

Make the hook exit with `exit 2` when the linter or type checker reports a problem. That exit code sends the failure straight back to Claude, and Claude reads it and fixes it without a prompt from you. Because the check is a hook, it fires on every run, whether or not you remember to ask for it.